**`commandPrinted` and `commandFailed` in plugin install results**

`commandPrinted` and `commandFailed` are fields in the results of this Claude Code command:

```bash
claude plugin install --json
```

Both were added in Claude Code 2.1.330 on November 20, 2026, and both describe the plugin's install command. `commandPrinted` is true when that install command wrote to stderr, the standard error stream. `commandFailed` covers three outcomes: the install command exited with an error, was killed, or timed out.